A brewery's batch-notes assistant is heading into a code freeze before its busiest season. The developer spots `anthropic-beta: files-api-2025-04-14` on every request that uploads or lists tasting sheets, and worries that it must be removed before the freeze or the app will break.

Nothing has to change yet. The Files API, the part of the Claude API that stores an upload once and lets Messages requests refer to it by `file_id`, is out of beta and requires no beta header. Requests that keep sending `files-api-2025-04-14` continue to work and continue to receive the beta response shapes, such as `{ data, has_more, first_id, last_id }` for a file list. Migration is optional, so the brewery can ship as is and drop the header in a quieter month. Dropping it switches responses to the current shapes, so the parsing code should be updated in the same change.